**Q: We asked Anthropic to turn on the Claude for Government Web import for one of our organizations. Will the people already in it notice anything?**

They will see a restart request. When Anthropic enables the Claude for Government Web import for an organization, Claude Desktop asks anyone already in that organization to restart within your agency's restart deadline.

This comes up because the import, which copies a user's conversations and projects from the retired web app, isn't always enabled in an organization that an administrator adds. The recommended sequence is to move in one person, have them start an import, and get it enabled through your Anthropic representative if Claude Desktop doesn't offer it. Everyone else is moved in after that.